`@anthropic-ai/sdk` version 0.119.0 is the minimum TypeScript SDK release for the out-of-beta Claude Files API, which stores files for Messages API requests. From that version on, file calls go through `client.files` and carry no beta header:

```typescript
import Anthropic from "@anthropic-ai/sdk";

const client = new Anthropic();

for await (const f of client.files.list()) {
  console.log(`${f.id}: ${f.filename}`);
}
```

Older code sent the beta header `files-api-2025-04-14` and should be moved off it.